On his first week in a research data team, a junior data engineer opens a converted instrument file and sees deeply nested JSON. He wants to know which part describes the format and which part holds the numbers he has to load.

The file follows the Allotrope Simple Model (ASM), a JSON-based standard for laboratory instrument data. The ASM schema overview in Anthropic's instrument-data-to-allotrope skill, part of the bio-research plugin, explains that an ASM document is hierarchical and has two parts. The manifest links to ontologies and schemas, so it tells a reader which definitions the file relies on. The data holds the actual measurements, organized by technique. To find the measured values, the engineer skips the manifest and reads the data part for the technique that was run.